# Reference card: subagents, worktrees, search and Remote Control in Claude Code 2.1.359

Four changes in Claude Code 2.1.359, dated January 5, 2027, matter for long sessions that delegate work and are watched from another device.

| Area | What the release changed |
|---|---|
| `general-purpose` agent | Uses Claude Code's main system prompt |
| `ExitWorktree` | Keeps a worktree that is still in use |
| WebSearch | Default limit of 1,000 calls |
| Remote Control | Uploads diffs without a whole file copy |

**The `general-purpose` agent.** This built-in agent previously ran on a separate and shorter system prompt. The release replaced that prompt with the main one that Claude Code uses.

**Leaving a worktree.** `ExitWorktree` began preserving any git worktree that a subagent or a teammate in an agent team is still using. Passing `discard_changes` did not override this.

**Web searches.** The default cap on WebSearch calls grew fivefold, from 200 to 1,000. The variable `CLAUDE_CODE_MAX_WEB_SEARCHES_PER_SESSION` sets another number, as in this example:

```bash
CLAUDE_CODE_MAX_WEB_SEARCHES_PER_SESSION=500 claude
```

**Remote Control.** This feature shows your session on your other devices. After the release, it uploaded the diff of an edit without a whole copy of the edited file. The `claude remote-control` command also stopped attaching a whole-file git diff for files that git ignores.